The Zillow plugin for Claude performs two financial calculations: home affordability and monthly mortgage payments. Its Claude marketplace listing says that these are calculated using live rates from Zillow Home Loans. Two entries in the plugin's tool list have names that match these jobs, `calculateHomeAffordability` and `interestRateMortgagePaymentSimulator`.